**Q: We'd like Claude Desktop to talk straight to our agency's identity provider. Do I put the OIDC details in the profile for our Claude for Government deployment?**

Leave those keys unset. Keys for a separate sign-in provider, such as `bootstrapOidc` and `inferenceGatewayOidc`, do not work with Claude for Government, because you cannot connect the app directly to your identity provider. Your identity provider is still part of sign-in, but users reach it through Claude for Government. When a user chooses **Sign in with your organization**, the app opens the Claude for Government host's sign-in page in the default browser. That page asks for the agency email address, then sends the browser to the sign-in service and on to your identity provider. The profile points the app at that host through `bootstrapUrl`.